**Q: Building a cost dashboard for our Claude API agents before we adopt compaction. What extra charge should I track, and does it matter which variant we use?**

Track the summarization call. Compaction, the server-side edit that summarizes the conversation and continues from there, makes a call to produce the summary, and that call is billed like any other request. It appears under `usage.iterations`, so read that field when you add up session cost.

As for variants, there are two: a token-threshold form and an on-demand form. Anthropic's docs prefer on-demand on platforms that offer it. Check the Compaction page for its current status and for which platforms have it before you design around it.